**A thread-level idle event in a single-agent Managed Agents session**

A developer running a single agent in Claude Managed Agents might not expect thread status events, since those mostly occur in multiagent sessions. One still shows up when the session pauses at its budget, because the primary thread then emits `session.thread_status_idle`, which includes a `stop_reason`. The same family tracks the other transitions of a thread under the names `session.thread_status_running`, `session.thread_status_rescheduled` and `session.thread_status_terminated`.